# Design note: organization sign-in paths and login restrictions for Claude Code

This note is for administrators planning how developers authenticate to Claude Code. It covers two organization sign-in paths and two settings that restrict logins.

## Sign-in paths

**Claude apps gateway.** This is a gateway that the organization hosts itself. Where one is running, developers authenticate with corporate SSO, either through the `/login` command or from VS Code.

**Enterprise Admin Console sign-in.** An Owner first turns this sign-in on for the organization's provider or gateway. Each developer then runs the following command in the shell and picks the organization in the browser:

```bash
claude auth login
```

The terminal message `Signed in to the organization` confirms the result. This path requires a suitable Claude Code version, so check the requirement before rollout.

## Restrictions

**`forceLoginOrgUUID`** is set in managed settings and requires claude.ai logins to belong to specific organizations. Tell developers about its side effect: first-launch setup shows the login prompt even after an earlier sign-in, and it does so whether or not the account is in a required organization. Developers log in with a qualifying account, and those who lack one ask an administrator to add them.

**`forceLoginMethod`** goes in a settings file and requires one kind of login. Under `"claudeai"`, an API key left from an earlier Claude Console login is not treated as an existing sign-in. Under `"console"`, a claude.ai account is not treated as one. A developer whose sign-in doesn't match sees the login prompt at first-launch setup and must log in with the account type that the setting names.